Claude Sonnet 4.6, Claude Sonnet 4.5 and Claude Sonnet 4 are listed at the same prices, in USD per million tokens (MTok): $3 for base input, $3.75 for 5-minute prompt cache writes, $6 for 1-hour prompt cache writes, $0.30 for cache hits and refreshes, and $15 for output. Sonnet 4.5 is retired except on Amazon Bedrock (bedrock-runtime), and Sonnet 4 is retired except on Claude Models on Google Cloud (Google managed).